# Pocket glossary for the computer use toolset

These terms describe the computer use tool in the Claude API, declared with `{"type": "computer_toolset_20260801"}` in `tools`. Claude Opus 5.5 on the Claude API accepts only this version. The tool isn't currently available in Claude Managed Agents.

**Member tool.** One desktop action inside the toolset, of which there are 17. Claude invokes a member by sending a `tool_use` block with the member in `name` and `"toolset_name": "computer"` beside it. The `input` object holds that member's own parameters and has no `action` field.

**Empty input.** The value `{}`, sent with the four members that need no parameters. `screenshot` captures the whole display as an image. `cursor_position` answers in text with the pointer's current `[x, y]`. `left_mouse_down` and `left_mouse_up` press and release the left button wherever the pointer already is, so `mouse_move` positions it first.

**Screenshot pixel space.** The coordinate system behind `coordinate`, `start_coordinate`, `region` and the position reported by `cursor_position`. Its units are pixels of the full-display screenshots that your application returns, and its origin is the top-left corner.

**Scaling back up.** The conversion needed when your application shrinks screenshots before sending them. Claude's numbers describe the smaller image, so they have to be enlarged again before they are applied to the real display.

**Pause.** What the `wait` member provides: a delay of `duration` seconds, 300 at most, before the next action. A typical use is giving an application time to load. This block asks for five seconds:

```json
{
  "type": "tool_use",
  "id": "toolu_...",
  "name": "wait",
  "toolset_name": "computer",
  "input": { "duration": 5 }
}
```